Renaud manages Zscaler for a manufacturer that has IP allowlisting enabled for Claude. Developers are about to pair Claude Code with the Claude in Chrome extension, and he is tempted to paste his proxy vendor's whole outgoing range into the allowlist.

The better step is routing. He sends `bridge.claudeusercontent.com`, the extension's WebSocket bridge, through the same proxy egress as `claude.ai` and `api.anthropic.com`, for example by placing it in the same Zscaler app segment. On Netskope the equivalent is the same steering policy.

If Renaud can't route it that way, he can add the egress address that the proxy uses for that host to the organization's IP allowlist. He should do so only when the address is dedicated to his organization, because a shared proxy egress range also admits the proxy vendor's other customers.